# Pull request: move the file-editing assistant from Claude Haiku 3 to Claude Haiku 5.5

**Scope.** The assistant calls the Messages API on Amazon Bedrock. A move from Claude Haiku 3 or Claude Haiku 3.5 requires everything a Claude Haiku 4.5 migration requires, plus a group of extra changes. This pull request covers the model ID, two shared request fixes and the extras. The other shared changes are tracked separately.

**Model ID**
- The assistant uses the `bedrock-runtime` endpoint, so its ID becomes `global.anthropic.claude-haiku-5-5`. A regional prefix can be used where `global.` stands.
- Reviewers who maintain Claude Haiku 4.5 services can compare: on that endpoint the old ID is `global.anthropic.claude-haiku-4-5-20251001-v1:0`. On `bedrock-mantle`, `anthropic.claude-haiku-4-5` turns into `anthropic.claude-haiku-5-5`.

**Request changes shared by every starting model**
- Removed `temperature`, `top_p` and `top_k` from the request builder.
- Removed assistant prefill, the habit of finishing `messages` with a partial assistant turn for the model to continue. The list now finishes with a user turn.

**Extras for Claude Haiku 3.5 and earlier**
- The text editor tool is now `text_editor_20250728`.
- `code_execution_20250522` must become `code_execution_20250825` or a later version wherever it is used. This assistant does not use it, so nothing changed.
- Added branches for the `refusal` and `model_context_window_exceeded` stop reasons. A stop reason is the `stop_reason` value on a response.
- The dispatcher matched tool call string parameters character for character. It now tolerates trailing newlines, so a value followed by a newline matches the same value without one.
- Prompts were reviewed.